`questions` and `answers` are the two fields a Claude Agent SDK `canUseTool` callback puts in its updated input when replying to `AskUserQuestion`, Claude's clarifying-question tool. `questions` is the original array passed through, and tool processing requires it. `answers` is an object in which each key is a question's `question` text and each value is the chosen option's `label`. In TypeScript:

```typescript
return {
  behavior: "allow",
  updatedInput: {
    questions: input.questions,
    answers: {
      "How should I format the output?": "Summary"
    }
  }
};
```